**Q: So I'm creating a session through the Claude Platform's beta Bedrock API with an S3 resource attached and some opening messages. If the sandbox never comes up, do I lose the session, and should I resend my messages?**

You keep the session, and you should not resend. When a Create Session request (`POST /anthropic/v1/sessions`) includes `initial_events` and the session has an `s3_mount` or `s3_object` resource, the request tries to start the session's sandbox but does not wait for it. If the sandbox fails to start, the session is created anyway. Any messages that the session accepted in `initial_events` are kept in that situation, which is why sending them a second time is the wrong move. This behavior is tied to the session having one of those two S3 resource types.